**`ncr-writeup` when a close cannot be recorded**

The `ncr-writeup` skill of Claude for Manufacturing says that if the Quality Register cannot be read or written during a run, a requested close of a nonconformance report (NCR) was not recorded. Claude must say so plainly and give the reason, in the form "NCR-2026-0141 was not closed in the register: [reason]. The Quality Register was not updated." The skill forbids reporting an NCR as closed when it was not written closed. The register offers no in-page editing.